**Check running** stays on the **Risk detection** page for as long as a check is under way in self-hosted Claude Managed Agents, and a check can take several minutes. Risk detection is the feature that reviews chosen agents for risks. Once the check ends, the page displays the results. Every combination of a risk and an agent gets its own row, and high risk is listed first.